Hard-coding a model's limits into an application is not the only way to know them. A developer building on Claude Sonnet 5.5 can have a script or service retrieve what the model is capable of, and which limits apply to it, programmatically. The part of Claude Platform that answers such queries is the Models API.